**Worked example: getting a studio's name onto Claude invoices**

Priya runs a small design studio and pays for Claude Max, which she bought on the web, with a card in her own name. She wants the invoices to carry the studio's name.

She begins by collecting what has already been issued. Every invoice for a web-purchased Pro, Max, or Ultra plan is emailed automatically to the billing email address, so she searches that inbox for the subject line "Your receipt from Anthropic." Three paid invoices turn up, all in her personal name.

Those three will stay as they are. A paid invoice is finalized, and there is no way to edit the information on it. Asking Anthropic would not change the outcome, because its internal teams cannot reissue paid invoices or modify details on earlier ones.

What Priya can change is the name setting attached to her payment method. In Settings > Billing, a checkbox labeled "Use a different name on invoices" is available when adding or updating a payment method. It exists for people who want a name other than the one tied to the card. She has two ways to reach it:

- She can update her current payment method and check the box there.
- She can click "Add payment method" to save another card and check the box while adding it.

Priya has a second card that she would rather use for the subscription, so she takes the second route. After saving the card, she opens the three-dot menu (More actions) next to it and chooses "Set as default", which makes it her default payment method.